**Q: Homepage is `https://www.example.com`. Which redirect URIs can I have when I publish a Linked billing app on Claude Platform?**

Drop the leading `www.` and you get `example.com`. Each redirect URI must be on that hostname or a subdomain of it, such as `auth.example.com`.

There are two exceptions. Local redirect URIs on `localhost`, `127.0.0.1`, or `[::1]` don't have to be on the homepage's domain. And if domains that your organization has already proven cover the homepage and every redirect URI that isn't local, the redirect URIs don't have to be on the homepage's domain either.

Valid redirect URIs aren't enough by themselves: client authentication must also be set up, and you can't publish the app until it is. Linked billing is part of the Claude Platform OAuth beta, so behavior can change.